# Joining Versus Starting a Meeting on iOS: A Comparison from the Zoom Plugin

The Zoom plugin is a Claude plugin for planning, building and debugging Zoom integrations. It lives under `partner-built/zoom-plugin` in the anthropics/knowledge-work-plugins GitHub repository. Its Meeting SDK skill includes an example called the iOS Join/Start Pattern, which lays out two ways for an iOS app to enter a Zoom meeting, one as an attendee and one as the host, and adds guardrails that cover both.

| | Join (attendee) | Start (host) |
|---|---|---|
| Number of steps | Four | Three |
| What the backend supplies | A short-lived signature | The host's `ZAK` and a role-aware signature |
| How the app enters | It calls join with the meeting number, passcode and display name | It calls the start path with the host token |
| Last step | Observe meeting status and user/video delegate events | Validate host-only feature permissions before showing controls |

Both flows open with the backend. An attendee app requests its short-lived signature, then initializes and authenticates the SDK, and it confirms that the callback reported success before it calls join. A host app receives two things from the backend, the `ZAK` (the host token) and a signature that reflects the user's role.

The flows also end differently. Once the join call is made, the attendee app watches meeting status along with user and video events, which reach it through delegates, the objects that the app registers to receive SDK events. After the start call, the host app has a check to run: it validates permissions for host-only features, and only then does it show the controls.